**Decision guide: running a Claude Code session that nobody is watching**

Claude Code's `default` permission mode (shown as Manual, alias `manual`) prompts before most edits, shell commands, and network requests, so a session left alone in it can end up waiting for an answer. Four options reduce that waiting.

*You want anything unapproved to be refused.* Choose the `dontAsk` mode. Every call that would have prompted is denied automatically, although in some setups a mod you installed can still approve some of those calls. File reads in your working directories, other actions that need no approval, and tools pre-approved through `/permissions` or `permissions.allow` rules keep running. `AskUserQuestion` and some other calls are denied even when you have allowed them.

*You want to keep your current mode.* Set `permissions.denyInsteadOfPrompting` to `true` in your user or managed settings. Calls that would wait on a prompt are denied, and the session keeps working. This key isn't a mode. It works together with whichever permission mode the session is in.

*You want actions reviewed without answering routine prompts yourself.* Choose `auto`. A background classifier checks actions such as shell commands and network requests against your request before they run.

*The session runs in an isolated container or VM.* Only in an isolated environment like these, where Claude Code can't cause damage, should you use `bypassPermissions`. It skips permission prompts, even for writes to protected paths such as `.git` and `.claude`. The actions that no mode auto-approves aren't skipped, and the cross-session messaging safeguards still apply.